Since a reorganization, Yuki, the HR systems administrator at a university, has had to add a department in Greenhouse, adjust who can access certain jobs, and check which reasons recruiters can choose when closing a position.

Organization setup is one of the areas covered by the official Greenhouse MCP server, the connector that links Claude to a Greenhouse recruiting workspace. The Claude marketplace listing says Claude can manage users, job permissions, departments, offices and custom fields. It can also look up roles, sources, referrers, email templates, close and rejection reasons, and pay inputs. The first group is described as managed and the second as looked up. Yuki can therefore ask Claude in plain language to handle the department and job permissions, and to look up the close reasons.